To get a correct dark chart in the graphing skill of the claude-tag-data-viz plugin, Claude passes a dark background color, and the foreground colors follow from that background's luminance:

```python
theme(bg="#0f1419")
```

The same call configures matplotlib's rcParams and hands back the resolved colors in ten fields: `bg`, `dark`, `text`, `muted`, `grid`, `spine`, `accent`, `secondary`, `series` and `font_css`. The function doing this is `theme(bg, font)`, one of the primitives in chartkit, the charting kit that Anthropic bundles with the skill.